To detect an incomplete ZIP of an Artifact version's files from `GET /v1/compliance/apps/code/artifacts/{artifact_id}/content` in the Compliance API, try to open it and look for the index, which is written last. The place to look is the single top-level folder that bears the Artifact's name. Included files sit in its `files/` subfolder, which is absent when the archive holds none. An archive that won't open is incomplete, and so is one whose top-level folder lacks the index, `files.json`.